The developer of a podcast transcription-and-summary service has finished configuring how her server proves itself to Anthropic's authorization server. She assumes the same settings now let it call Claude, and she is about to skip any further identity work.

Linked billing, the beta feature through which customers pay for Claude usage with their own Claude organization, uses two separate mechanisms. Client authentication proves that a request to `auth.claude.com`, Anthropic's authorization server, comes from her OAuth app. It relies on a client assertion, a short-lived JWT from her identity provider.

Calling the Claude API is a different matter. Her back end does that as the operator service account, the non-human account that bills linked customers, and it authenticates through a federation rule of its own. She therefore needs to create the service account and its federation rule in addition to client authentication.